**Q: Finance asked me for one sentence on what we lose by running Sonnet instead of Opus for code changes. Got measured numbers?**

Here is one: on Anthropic's internal agentic-coding benchmark, Claude Sonnet 5.5 scored about 9 points below Claude Opus 5.5 for about two fifths of the cost per attempt.

The underlying figures are 77.8% at $0.33 USD for Claude Sonnet 5.5 and 86.6% at $0.84 USD for Claude Opus 5.5. Each model worked alone, with no advisor model to consult, and at its default effort level. Those defaults differ: `high` for Claude Sonnet 5.5 and `medium` for Claude Opus 5.5. The benchmark is 370 repository tasks graded by their own tests, with one attempt per task for Sonnet 5.5 and five for Opus 5.5.